**Why the later file's value takes effect in a split Claude Code policy**

An administrator might find that `cleanupPeriodDays` in `managed-settings.json` isn't the number Claude Code uses. One cause is a file in `managed-settings.d/` that sets the same key, for example `"cleanupPeriodDays": 7`. Claude Code reads `managed-settings.json` before the directory's files, which it takes alphabetically, and for keys that hold one value the last file to set the key replaces the earlier setting. This is the single-value merge rule, and it covers `"model": "opus"` in the same way.